Leadership at a publishing group has asked Renée for a launch plan covering the Claude change in which one conversation handles both chatting and longer file work. Her draft has a single line: switch it on Monday.

The recommended rollout for the new unified Claude experience (Chat and Cowork unified, on Enterprise plans) is staged:

1. Complete the security review.
2. Begin in a sandbox organization, if the company has one, or with a pilot group defined by a role.
3. Before turning the experience on, review the network egress, connector, sharing, and Computer access settings.
4. Watch usage and collect feedback for two to four weeks.
5. Expand in waves.

If Renée pilots through a role, built-in roles and roles on "All capabilities" or "All generally available" can't be excluded, so those users join the pilot unless she moves them first.